If a tool computes a sum for Claude, the number needs converting to a string first. Python does it with `return str(a + b)`, and TypeScript with `return String(input.a + input.b);`. JSON objects get the same treatment through `json.dumps(...)` in Python or `JSON.stringify(...)` in TypeScript. This encoding step is the rule for structured data in the tool runner, the beta helper in Anthropic's SDKs that runs Claude's tool calls, where each returned string becomes a single text content block.